**Q: If I drop from Claude Opus 5.6 to a cheaper model, do I lose context window? And what do I gain in speed?**

Among these four models you lose none: Claude Fable 5.2, Claude Opus 5.6, Claude Sonnet 5.6, and Claude Haiku 5.5 each offer 1M tokens of context and 128K tokens of max output. Price per million tokens and comparative latency do vary:

| Model | Input / output | Latency |
| :-- | :-- | :-- |
| Claude Fable 5.2 | $8 / $40 | Moderate |
| Claude Opus 5.6 | $4 / $20 | Moderate |
| Claude Sonnet 5.6 | $2 / $10 | Fast |
| Claude Haiku 5.5 | From $0.10 / $0.50 | Fastest |

The latency labels are relative to the current lineup. What you actually measure depends on prompt length, output length, and thinking effort.